A hotel group's concierge chatbot puts a huge city guide at the top of each Claude API request and caches it. In the capacity spreadsheet, an engineer counts the guide as zero tokens, reasoning that cached text is stored elsewhere and leaves the whole window for guest conversation.

The spreadsheet is wrong. Prompt caching changes what the hotel pays for the tokens in a cached prompt prefix. It does not change whether they count: the guide occupies the same space in Claude's context window cached or uncached, and guest messages and replies share whatever remains.

The engineer should budget for the guide's full size and can use the token counting API to estimate usage before sending. If long guest chats regularly approach the limit, server-side compaction, in beta for Claude 4.6 and later models and Claude Mythos Preview, summarizes earlier parts of the conversation.